Block indexes, rather than character offsets or page numbers, locate a citation into a custom content document on the Claude API. C# code reads the range from `StartBlockIndex` and `EndBlockIndex` and the quoted words from `CitedText`. All three are properties of `CitationContentBlockLocation` in the C# SDK, and `TryPickCitationContentBlockLocation` extracts that variant from a citation.

```csharp
foreach (var citation in text.Citations ?? [])
{
    if (citation.TryPickCitationContentBlockLocation(out var range))
        Console.WriteLine($"blocks {range.StartBlockIndex} to {range.EndBlockIndex}: {range.CitedText}");
}
```